A developer at a veterinary clinic chain wants Claude to turn appointment notes into discharge summaries. She has already drafted twelve pages of instructions covering every case she can picture, and she has not yet watched Claude attempt a single summary.

An Agent Skill fits her goal: a `SKILL.md` file of instructions, with optional extra files, that Claude reads when the Skill becomes relevant. Her order of work is backwards, however. Evaluations, meaning test scenarios that measure how well the task gets done, should be created before extensive documentation. Many of her twelve pages may address imagined problems or requirements that never materialize.

She should set the draft aside, run Claude on representative notes with no Skill, record the specific failures and build evaluations around them. The instructions she then writes target problems she has actually seen.